Sending nothing but the new type is the quickest way to strip a `coordinator` agent in Claude Managed Agents (beta) of its helpers:

```json
{
  "multiagent": { "type": "multiagent_20261001" }
}
```

After this update the agent has no listed subagents and no advisor model, yet it can start workflow runs (programs that run many agents in the background) and define subagents itself. Each outcome is a default that fills an omitted setting during migration: `subagents.predefined_agents` becomes empty, `advisor` becomes disabled, and `workflows` and `subagents.inline_agents` become enabled. Amazon Bedrock doesn't accept this type.